**Opt-in UI state in the email agent demo**

Opt-in is how the UI State and Components Specification for the email agent demo in `anthropics/claude-agent-sdk-demos` describes UI state, the persistent, structured data that React components render in chat. UI state is optional and is only used when explicitly accessed, which in actions and listeners happens through `uiState.get` and `uiState.set`. The migration path pairs this with gradual adoption: an existing implementation can migrate one feature at a time.